# How to set environment variables for RTMS AI integrations in the Zoom plugin

The Zoom plugin is a partner-built Claude plugin in the anthropics/knowledge-work-plugins repository for planning, building and debugging Zoom integrations. Its RTMS skill includes a guide to AI integration patterns. In those patterns, an application uses the `@zoom/rtms` package to receive audio or transcript data from a meeting, webinar or Video SDK session and passes that data to an AI service. The guide lists the environment variables for this setup in one block:

```bash
# Zoom RTMS
ZM_RTMS_CLIENT=your_client_id
ZM_RTMS_SECRET=your_client_secret

# AI Services
OPENAI_API_KEY=sk-...
DEEPGRAM_API_KEY=...
ASSEMBLYAI_API_KEY=...

# OpenRouter (free models)
OPENROUTER_API_KEY=sk-or-...
```

**Step 1: add the Zoom credentials.** Put the client ID in `ZM_RTMS_CLIENT` and the client secret in `ZM_RTMS_SECRET`. These two variables make up the Zoom RTMS group.

**Step 2: add the AI service keys.** Three variables appear under AI Services: `OPENAI_API_KEY`, `DEEPGRAM_API_KEY` and `ASSEMBLYAI_API_KEY`. The example code reads them from `process.env`. The Deepgram transcription example, for instance, builds its client this way:

```javascript
import { createClient } from "@deepgram/sdk";

const deepgram = createClient(process.env.DEEPGRAM_API_KEY);
```

**Step 3: add the OpenRouter key.** `OPENROUTER_API_KEY` has its own group, labeled for free models, and its placeholder value starts with `sk-or-`.

**Step 4: pick a production model.** For production use, the guide's recommendation is OpenRouter with `google/gemini-2.5-pro`. Its stated reason is that this model supports vision and XML tagging.